**Where do I get Claude in Excel, and is there a keyboard shortcut? I switch between a Mac and a PC.**

Install Claude in Excel from Microsoft AppSource. Once it is installed, the shortcut that opens it depends on which machine you are using:

- Mac: Ctrl+Option+C
- Windows: Ctrl+Alt+C

The two shortcuts differ only in the middle key, which is Option on the Mac and Alt on Windows. Claude in Excel runs as a sidebar in your spreadsheet, where it reads your data and makes changes through conversation. If the first workbook you open is one that somebody else built, begin by typing "Walk me through this model."